A marketing agency's campaign agent, built on Claude Fable 5, works asynchronously for hours. Twenty minutes in, it has drafted an announcement email that the account manager needs word for word. The developer's workaround makes the agent stop, print the draft, and wait to be restarted.

A send-to-user tool removes the stop. It is a client-side tool the developer defines, named `send_to_user`, through which a long-running, asynchronous Claude Fable 5 agent surfaces a message exactly as written without ending its turn. It suits deliverables such as a drafted message or generated code snippet, progress updates with specific numbers, and direct replies to questions the user asks mid-loop.

The developer defines the tool, displays its input in the app, and adds a system prompt instruction to call it, since Claude Fable 5 rarely does so unprompted. The email appears while the campaign work continues.